Subtitles burned into a video and a transcript delivered as text are handled by separate commands in VideoDB, a plugin in the Claude marketplace. The text version comes from `/videodb:transcript`. Burning the subtitles in, with a style like "white on black box" or an instruction like "translate to Spanish", is the work of `/subtitles`, whose usage is:

```
/videodb:subtitles <YouTube link, URL or m- id> [style, e.g. "white on black box" or "translate to Spanish"]
```